A property listings site written in PHP has tests covering the request bodies it sends to Claude and the code that reads replies. The team hears that v1 of the Claude PHP SDK, for API version `2026-10-21`, handles named constants differently, and asks how many tests this one change puts at risk.

The change is narrow. When an enum case such as `AllowedCaller::DIRECT` is passed to `with()` or to a setter like `withAllowedCallers()`, v1 stores the case's value, where earlier versions stored the case. This leaves the JSON the SDK sends exactly as it was, and it does not alter objects the SDK constructs from a response.

Tests on request bodies and reply handling need no edits for this change. The ones to fix read back a property the team set and compare it with a case; they should compare with the case's value, such as `AllowedCaller::DIRECT->value`.